**I listed the egress IP for `claude.ai` and `api.anthropic.com` in our Claude Enterprise allowlist. Anything else before we roll out Cowork?**

Check one more host: `bridge.claudeusercontent.com`. Cowork connects through it, and so do Claude in Chrome, Remote Tools, and work across apps in the Office add-ins. If your proxy sends that host out through the same public address as `claude.ai` and `api.anthropic.com`, the entry you already have is enough. If the proxy routes it through a different address, add that address to the allowlist as well. Ask whoever runs the proxy to confirm the outbound address for all three hosts. IP allowlisting is a beta feature, and its behavior can change.